**Where the seconds go in a Claude task**

A task on the Claude API lasts as long as all of its calls put together. Within each call there is a wait for the first token, called time to first token (TTFT), followed by the writing of output tokens at some output speed. Four quantities therefore shape the total: TTFT, output speed, tokens written, and number of calls. Model choice and effort act on different ones.

Choosing a smaller Claude model usually improves the first two: TTFT gets shorter and output speed gets higher. The gain is not guaranteed to survive. A candidate that writes several times as many tokens, or that needs more calls, can give the speed back. A candidate that thinks before its first output shows the user something later, even though its TTFT is shorter.

Choosing a more capable model can work on the last quantity, because such a model sometimes finishes in fewer turns. That route costs money, and the amount it adds per task counts against the cost limit set for the work.

Effort, the setting for how many tokens the model spends, acts on the token count. A lower level gives up some capability for fewer tokens, so each call ends sooner while output speed stays about where it was. In a loop, the level usually alters the number of calls as well.

Since these quantities can move in opposite directions, TTFT or output speed taken alone can mislead: a faster model isn't automatically a faster task. Candidates are compared on an eval, the application's scored set of tasks, in seconds per completed task. Output tokens per task are reported beside that figure.